**Who is allowed to look at which cases while hill-climbing a Claude app on an eval?**

Hill-climbing means running a fixed eval, reading failures, changing the app and running again. The default setup splits the cases into train and test. The analyzer, which reads transcripts to propose changes, reads the train transcripts each round. Test is every remaining case, and the analyzer never opens it. Both slices are scored every round, and the test score picks the winning round and serves as the headline number. The reason for the wall is that the analyzer will, by design, fix the specific cases it sees. Small sets and cross-case metrics such as ranking are left unsplit, and large sets (~150+ cases) can optionally add a validation slice.